A Bundle plugins update in the Claude Tag API (beta, Claude Enterprise only) replaces the entire plugin list of the Bundle, the object that loads plugins into Claude's Slack sessions. Any plugin missing from the request is removed. That includes a plugin someone added in claude.ai after you read the list, which is why the request should be built from a fresh read. Sending an empty list removes all of the Bundle's plugins.